Every Monday, a developer of an online grocery storefront has a scheduled task in Claude Enterprise summarize her team's backlog in the cloud. Weeks later she searches for "substitution rules", a phrase she remembers from one run's output, and gets nothing back. Her company encrypts its Claude data with its own key.

This is expected in a Claude Enterprise organization with customer-managed encryption keys (CMEK). Cowork sessions in the cloud aren't indexed, and that includes cloud runs of scheduled tasks. Search therefore matches only their titles, and a phrase that appears solely in the body of a session won't produce a result.

To find the run, she should search for words in its title. The run's content, along with the scheduled task's name and instructions in the unified Claude experience (which brings chat and Cowork together), is encrypted with the organization's key.